Before his agency adopts a search optimization plugin, technical lead Arjun wants to see which actions it exposes to Claude, particularly which ones create or remove records.

The Claude marketplace listing for Rampify names its tools. General ones include `crawl_site`, `derive_keyword_clusters`, `generate_meta`, `generate_schema` and `generate_description`. Nine tools create things:

```
create_campaign
create_content_spec
create_feature_spec
create_keyword_cluster
create_product
create_project
create_spec_criterion
create_spec_task
create_tracked_link
```

Four tools delete things:

```
delete_keyword_cluster
delete_product
delete_spec_criterion
delete_spec_task
```

Comparing the two groups, Arjun can see that keyword clusters, products, spec criteria and spec tasks each have both a creation tool and a deletion tool in Rampify's list. The listing also names six further tools whose names begin with `discovery_`.